**Q: Writing error handling for our EFS onboarding script. What should the `baa_confirmation_required` branch do?**

Have it stop and flag that customer for a step in the Claude Console. In the Enterprise Frontier Safeguards (EFS) flow, `baa_confirmation_required` can come back from the Admin API request that attaches a customer's bucket to an already linked workspace, meaning a workspace tied to one customer's user profile. That's the request that sets `safeguards_storage` and `transcripts_storage` to the same bucket and turns off Anthropic Human Review.

When you get this response, create a new linked workspace in the Claude Console instead of turning on EFS in the existing one. A useful log message for the branch names the customer's user profile ID and tells the operator that a new linked workspace is needed, created in the Console.